Prophecy DataGPT, Prophecy's plugin for Claude, includes ten databox tools. One is named simply `prophecy_databox`. The other nine add a suffix to that name: `prophecy_databox_copy`, `prophecy_databox_create_folder`, `prophecy_databox_delete`, `prophecy_databox_download_file`, `prophecy_databox_list`, `prophecy_databox_move`, `prophecy_databox_preview_file`, `prophecy_databox_search` and `prophecy_databox_upload_file`. All ten appear in the tool list on the plugin's Claude marketplace page.